**Ten minutes after saving, a bucket still isn't `active`**

That is within the normal range for a platform configuring Enterprise Frontier Safeguards (EFS, beta) on Google Cloud, because Anthropic typically needs about half an hour to check the saved buckets and keys. Keep reading the settings and look for one of two results. Either each bucket and key reaches `active`, or a check fails and the response identifies the problem. A failure calls for fixing that problem and then saving the settings a second time. The beta Python SDK method for reading them is `data_controls.retrieve`:

```python
print(
    client.beta.organization.providers.google.projects.data_controls.retrieve(
        project_number
    )
)
```